**Q: What does the "disk full" login refresh failure look like in headless logs? I only know the interactive wording.**

In Claude Code's non-interactive mode (`-p`) and in the Agent SDK, it reads:

```text
Failed to refresh OAuth token: the disk that holds the Claude Code config directory (~/.claude by default), or your disk quota on it, is full. Delete files you no longer need on that disk and retry; signing in again won't help
```

The interactive version opens with `Could not refresh your login:` instead. Note that the error for another process holding the refresh lock also starts with `Failed to refresh OAuth token:`, so read past that prefix. To recover, clear space on that disk and rerun the `claude -p` command.